Claude users who want financial market data, whether current figures or historical records, can find a plugin for it in the marketplace on claude.com. That plugin is FMP. It works through a suite of tools that return real-time as well as historical financial data, and the marketplace summarizes its scope as comprehensive financial market data.